**Do I have to add `display: "summarized"` on Claude Opus 4.6, and does it even work with the token-budget style?**

You don't have to add it. On Claude 4.6 and earlier models, `display` in the Messages API's `thinking` parameter already defaults to `"summarized"`, so every `thinking` block in the response holds a summary of the thinking.

The field has two values. `"summarized"` returns the summary, and `"omitted"` leaves the block's `thinking` field empty, though the block must still be passed back. `display` can accompany either `type: "adaptive"` or `type: "enabled"`, the manual mode that uses `budget_tokens`, so it works with the budget style too. The default differs on Claude 4.7 and later models and Claude Mythos Preview, where it is `"omitted"`.